**The marker line on scanned subagent reports**

The marker line is a line that Claude Code's subagent output scan prepends to a subagent's final report. It starts with:

```text
[harness: subagent output matched instruction-shaped pattern(s):
```

Two things trigger it: the report imitates a tag like `<system-reminder>`, or it mentions permission settings such as `bypassPermissions` or `--dangerously-skip-permissions`. For permission-setting mentions, the marker line is the only change, and the mentioned text stays exactly as the subagent wrote it.